**Log shrank. Saved size 212, new Access Transparency checkpoint says 209, signatures fine. Ignore?**

Fail the run. The Access Transparency transparency log (beta) is append-only, so a checkpoint with a smaller tree size than the one you saved fails the check no matter how well it is signed. A second failure is easier to miss: the sizes are the same but the root hashes are not. In Python, with your own variables:

```python
if new_size < saved_size:
    raise SystemExit("append-only check failed: tree shrank")
if new_size == saved_size and new_root != saved_root:
    raise SystemExit("append-only check failed: root hash differs")
```

The remaining case is a larger tree, where you verify the RFC 9162 consistency proof from the saved size and root hash to the new ones.